**Link account** is the Verification Portal button that starts linking a Google Cloud project for Enterprise Frontier Safeguards (EFS, beta) on Claude models on Google Cloud (Google managed), for companies serving Claude to their own customers. Check first which Anthropic organization you're signed in to, because you can't unlink a project yourself.

1. At portal.anthropic.com, open **Linked accounts** and click **Link account**.
2. Select **Google Cloud** and enter the project ID.
3. Run the gcloud commands that the portal displays, then click **I've granted access**.
4. Select **Customer use** and click **Verify**.